**`shared.anchor_task` in a science lesson: what goes there?**

The lesson's anchoring phenomenon goes there. In the science mapping of the `k12-lesson-differentiation` skill, part of Anthropic's anthropics/k12-teacher-skills repository, the field `shared.anchor_task` of `differentiation.json` holds the anchoring phenomenon, which is the phenomenon that students in the lesson work to make sense of. The name is easy to confuse with `anchor_activity`, a different shared item that supplies the "If you finish early" task printed on every worksheet. For science, `shared.anchor_task` carries the phenomenon and `anchor_activity` carries the early-finisher task.